Errors thrown by Zoom Campaign SDK methods often point to timing, credentials or a blocked script. Timing means a call made before the `zoomCampaignSdk:ready` event. The credential side covers an invalid API key or missing campaign configuration. Blocking can come from CSP (Content Security Policy), from ad-blockers or from the tag-manager path. The partner-built Zoom plugin for Claude gives these as likely causes in "Common Drift and Breaks", its Contact Center troubleshooting guide.